A .NET team building a warehouse system wants Claude to turn drivers' free-text delivery notes into records. A `DeliveryNote` type already exists in the codebase, and nobody wants to maintain a second description of the same fields in JSON.

Structured outputs, which make Claude's response follow a JSON schema, can start from that type in the Claude C# SDK. The generic `Create<T>()` overload of `client.Messages` accepts a plain class or a record as its type argument. The SDK derives a JSON schema from the type, transforms the schema, and parses each text block of the reply back into the type.

```csharp
using Anthropic;
using Anthropic.Models.Messages;
using Anthropic.Services;

var client = new AnthropicClient();

var response = await client.Messages.Create<DeliveryNote>(new MessageCreateParams
{
    Model = Model.ClaudeOpus5_6,
    MaxTokens = 1024,
    Messages = [
        new UserMessageParam { Content = "Extract the note: delivered by Omar, one box damaged." }
    ],
});

public record DeliveryNote
{
    public string Driver { get; set; } = "";
    public bool Damaged { get; set; }
}
```